**Interview questions with model answers: forcing tool calls in the Claude Messages API**

**Q1. What does forced tool use mean, and how do you request it?**
It makes Claude call a tool even when a direct answer was possible. You request it through the type of the `tool_choice` parameter. With `tool`, you name the tool. With `any`, Claude chooses among the tools you supplied. A complete answer adds two conditions: the model must accept forced tool use, and manual extended thinking must be off.

**Q2. Which models refuse it?**
Two versions in each of four families: Claude Fable 5.2 and 5.1, Claude Mythos 5.2 and 5.1, Claude Opus 5.6 and 5.5, and Claude Sonnet 5.6 and 5.5. All eight return a 400 error for `tool` and for `any`. Thinking settings make no difference on them, so they need an alternative to forced tool use.

**Q3. On Claude Opus 5, can you combine a forced call with thinking?**
That depends on the kind of thinking. Claude Opus 5 (`claude-opus-5`) is outside the list of eight, so it accepts forced tool use, as do the other models outside that list. On those models adaptive thinking is compatible with a forced call. Manual extended thinking, set with `thinking: {type: "enabled"}`, produces an error.

**Q4. A pipeline needs a tool call every time, and inputs that always match the schema. What do you configure?**
Two settings together. Set the `tool_choice` type to `any` for the guaranteed call, and put `strict: true` on the tool definitions, which is called strict tool use, for the guaranteed schema match.

**Q5. Would the Q4 configuration run on Claude Sonnet 5.5?**
No. It depends on `any`, and Claude Sonnet 5.5 answers `any` with a 400 error.